**Decision Guide: Finding the Relevant Resource in Anthropic's Founder's Playbook**

"The Founder's Playbook: Building an AI-Native Startup," a guide from Anthropic, lists customer stories and support options. A founder can pick among them by situation.

**If the product handles clinical data,** start with Carta Healthcare. Claude powers its clinical abstraction platform, which the guide says processes 22,000 surgical cases per year and cuts data abstraction time by 66%.

**If the product runs care operations around the clock,** read about Zingage, an AI agent platform for 24/7 automated operations at home-care agencies. It orchestrates across an EMR (electronic medical record system) and multiple communication channels through Claude's structured tool calling, safeguarding PHI (protected health information) as it does so. According to the guide, it draws on Claude's contextual reasoning so that agents deliver nuanced outcomes tailored to the patient and do not simply pattern-match to the most common response.

**If the customers are security teams,** Cogent is the closest match. This applied AI lab automates critical enterprise security tasks, with Claude as the reasoning layer for agents that investigate, prioritize and remediate across the full vulnerability lifecycle.

**If the customers are in-house lawyers,** look at GC AI. Its founders applied their domain expertise to a Claude-powered platform shaped by real in-house practice: playbooks specific to each company, stakeholders from several functions, and risk tolerance thresholds that vary.

**If the startup works with one of Anthropic's VC partners,** the Anthropic Startups Program is aimed at it, offering free API credits, the highest tier of publicly available rate limits, and invitations to exclusive founder events and workshops.